A discovered repository skill in Claude Managed Agents (beta) is a skill found under `.claude/skills` in a GitHub repository mounted on the session. The agent is handed three details about each one: its name, its description, and its path in the sandbox. The instructions come later. Once a task matches the skill, the agent opens its `SKILL.md` file and reads it, including any scripts and resources shipped with the skill. This discovery happens in cloud sandboxes and depends on the agent's `read` tool being enabled.